**`auth.claude.com` shares the error code with the person**

`auth.claude.com`, which returns linking errors in Claude Platform OAuth linked billing (beta), addresses the person directly in one case. If their Claude organization is already connected through another of the app's user profiles, it asks them to contact the app's developer with the code `user_profile_already_linked`. That request comes first: by the time the redirect with the error and the `state` value reaches the app, the person has been asked.